"Why do AI models hallucinate?" is an entry under "Capabilities and limitations" in Claude Academy's "How AI works" collection. It explains what AI researchers mean when they talk about hallucination in AI models and why hallucination may occur. It also offers tactics that people can use to spot hallucination in their own conversations with AI.